# Reference card: Claude search results at a glance

**What the feature is.** A `search_result` content block gives Claude a passage from your own content along with a source and title, so that answers can cite it the way web search results are cited. The feature's status is stable.

**Models.** All of them. Sending these blocks places no constraint on model selection, so a request can use `claude-haiku-5-5`, `claude-opus-5-5` or any other model.

**Messages API platforms.** Support covers all models on each of these:

- Claude API
- Claude Platform on AWS
- Amazon Bedrock
- Amazon Bedrock (bedrock-runtime)
- Claude Models on Google Cloud (Anthropic managed)
- Claude Models on Google Cloud (Google managed)
- Microsoft Foundry

**Data handling.**

| Program | Status for search results |
| --- | --- |
| Zero data retention | Eligible, with restrictions for Covered Models |
| HIPAA readiness | Eligible |

**Endpoint for that status.** The applicable endpoint is `/v1/messages` with a `search_results` source. No other endpoint is named alongside these two statuses.

**Reading the card correctly.** Model availability and zero data retention eligibility answer different questions. The first says that every model can take `search_result` blocks. The second carries an exception, because the models designated as Covered Models are subject to restrictions on zero data retention. A model can therefore support the feature fully and still fall under those restrictions. The HIPAA status is stated as eligible without that qualifier.

**Spelling.** The content block's `type` is the singular `search_result`, while the endpoint description uses the plural `search_results` for the source. Request bodies use the singular form for the block type:

```json
{
  "type": "search_result",
  "source": "https://example.com/article",
  "title": "Article Title",
  "content": [{ "type": "text", "text": "The passage to cite." }]
}
```